**Q: I'm reading through Anthropic's Chat SDK × Managed Agents quickstart and can't find the table that links chats to agent sessions. How does a message reach the right session?**

You won't find one, because the quickstart has no mapping table. The browser page creates the Managed Agents session before anything else: it calls `POST /api/sessions`, which runs `sessions.create()`. The page then hands the returned session ID to `useChat` as its `threadId`.

On the server, the bridge (the code that connects Vercel's Chat SDK to Managed Agents) recovers the session ID by decoding the thread ID with `adapters.web.decodeThreadId`, and it uses that value directly. The ID makes the round trip through the browser, so no lookup is needed.